# Code review: fetching the next page of Message Batches on Google Cloud

**Submitted script.** It calls List Message Batches (`GET /v1/messages/batches`) on Google Cloud (Anthropic managed) and is meant to fetch the page that follows an earlier response. `$FIRST_ID` holds that response's `first_id`.

```bash
BASE="https://claude.googleapis.com/v1/projects/$ANTHROPIC_GOOGLE_CLOUD_PROJECT/locations/global/workspaces/$ANTHROPIC_GOOGLE_CLOUD_WORKSPACE_ID/invoke/v1/messages/batches"

curl "$BASE?after_id=$FIRST_ID" \
    -H 'anthropic-version: 2026-10-21' \
    -H "Authorization: Bearer $(gcloud auth application-default print-access-token)"
```

**Approved: URL and authentication.** The project and workspace ID sit in the path under `locations/global`, followed by `invoke/v1/messages/batches`. The bearer token comes from `gcloud auth application-default print-access-token`, which is correct for this platform.

**Change requested: wrong cursor.** A cursor is the object ID that anchors a page. `after_id` returns the results immediately after the named object, while `before_id` returns those immediately before it. The script anchors on the first item of the current page instead of the last. The next page needs `last_id` as `after_id`, and `first_id` pairs with `before_id` for the previous page:

```bash
curl "$BASE?after_id=$LAST_ID" \
    -H 'anthropic-version: 2026-10-21' \
    -H "Authorization: Bearer $(gcloud auth application-default print-access-token)"
```

Set `$LAST_ID` from the earlier response's `last_id`.

**Change requested: no stop condition.** The response holds `data` (an array of `MessageBatch` objects), `first_id`, `last_id` and `has_more`. The script ignores `has_more`, the boolean that reports whether more results remain in the requested page direction. Test it before making another call.

**Change requested: null handling.** Both `first_id` and `last_id` are typed as string or null. Guard against null so that it never ends up in the query string.